**Reference card: what the SDK thread helper recovers from**

The Claude SDKs' thread helper drives message threads, a beta feature of the Messages API (header `message-threads-2026-08-12`). A thread stores the conversation briefly so that continue requests send only new messages. A replay means sending the whole conversation again in a new create request.

| Event | Helper behavior | Left to you |
| --- | --- | --- |
| 404 with `thread_not_found` | Replays once by itself, without the `cache_control` breakpoints of earlier turns | Keep a response that stopped with `schema_enforcement_failed` out of the replay, since the helper can include it |
| 404 again right after a replay | Replays on every turn, unless told to send without `thread` | Create the helper with the option below; the API might be unable to store the conversation, such as a very large one |
| Stream drops before `message_stop` | Doesn't retry the continue request | Know that this differs from the manual procedure |

When you send `thread` yourself, a dropped continue stream calls for resending the same request. If that returns `thread_already_continued` or `thread_continue_in_flight`, the server had saved the response or was still generating it, and replaying your exact copy is safe. With a strict tool or a JSON output format, start a new thread instead of continuing.

The option for unthreaded sending is `unsupported_request_behavior`, set to `continue_unthreaded`. These languages spell one or both differently:

| Language | Option | Value |
| --- | --- | --- |
| TypeScript, PHP | `unsupportedRequestBehavior` | `continue_unthreaded` |
| Java | `unsupportedRequestBehavior` | `CONTINUE_UNTHREADED` |
| C# | `UnsupportedRequestBehavior` | `ContinueUnthreaded` |
| Go | `UnsupportedRequestBehavior` | `BetaMessageThreadUnsupportedRequestBehaviorContinueUnthreaded` |
| Ruby | `unsupported_request_behavior` | `:continue_unthreaded` |